**To keep Claude's reasoning in history, I check each block's type against `"thinking"`. That catches all of it, right?**

It misses one kind. The Claude API has a second block type for reasoning, `redacted_thinking`, which it can return when part of the reasoning is redacted for safety. Such a block has encrypted data and no text. A check for type `thinking` alone throws it away, nothing warns you at that moment, and the turn breaks.

A redacted block has to be sent back like any other thinking block. Drop the type check and add the response's `content` to `messages` unchanged, as one assistant message, so that both block types survive.